Before a reorganization of her team, the technical director of an indie board-game rules helper needs a terminal that can manage her company's Claude organization. She holds the admin role and has the latest version of the `ant` CLI.

She opens a shell reserved for administration, since these commands change environment variables, and runs them in order:

```bash
ant profile list

unset ANTHROPIC_API_KEY

ant auth login --profile admin --admin
export ANTHROPIC_AUTH_TOKEN=$(ant auth print-credentials \
  --profile admin --access-token)
```

A profile is the name that `ant` stores a sign-in under. The listing comes first because an asterisk marks the active profile, and she needs that name to switch back: the sign-in makes `admin` active, for her other shells as well. Unsetting the key matters because the SDK and CLI use it instead of the token while it's set. `--admin` adds the `org:admin` scope.